Hiroshi handles data for a community health charity. He now has a diagram from Claude showing which steps in the program's logic are shaky, but his evaluator will ask what the charity intends to track, and a picture doesn't answer that.

The diagram is a theory of change, a causal chain in which each arrow rests on an assumption. Hiroshi can continue the same chat with Claude and ask:

```
For each of the arrows you flagged as weak, give me one thing I could measure this year to know whether the assumption is holding.
```

Claude takes the assumptions it marked as shakiest and proposes one concrete thing to track for each. The result turns the theory of change into a data plan that Hiroshi can bring to the evaluation conversation.